**I'd like my browser executor to be stateless between Claude's tool calls. Doable?**

Not if Claude targets elements by reference. With the browser use tool (`browser_toolset_20260801`) on the Claude API, your executor is the code that runs Claude's calls against your browser, and it issues the tags such as `[ref_5]` in `read_page` and `find` output. It has to remember which node each tag stands for, whether as an accessibility-node ID, a stored selector, or something equivalent, and act on that node when the reference comes back.

That mapping also has to be stable. Once a number has been handed out for a tab, leave it unchanged until the tab navigates. Renumbering earlier silently invalidates references Claude is still holding.